An administrator can't find out from Claude Desktop which files a user downloaded from an SSH host, because neither the app's logs nor its telemetry hold such a list. Less detailed information is available: the hosts that the app connected to and, only while `remoteFileDownloads` is `all`, how large each copy was and how long it took. Those records are in `ssh.log`, in the logs directory on the device.